Anthropic's real-time safeguards run on Claude API inputs and outputs by default. They cover both what is sent to Claude and what comes back, and a developer does not have to switch them on. No additional opt-in filter exists to enable. A developer who wants further screening can add a moderation layer in their own application, following the moderation guidance in Anthropic's developer docs.